**Cowork and its other name in Claude Desktop**

Cowork is the name that the Claude for Government documentation and the admin portal's **Config** page use for the Claude Desktop feature where members give Claude longer work, such as research, analysis, and drafting documents, to complete on its own. Claude Desktop 19.28495.0 or later calls this same feature "tasks", so the app and the **Config** page use different words for it.